The EULER plugin for Claude includes five deal and financial tools among the 24 that its Claude marketplace listing names:

- `get_search_deals`
- `manage_deals`
- `charges_lookup`
- `company_invoices`
- `commissions`

EULER is a plugin for managing a partner program with Claude. Deals and commissions are also two of the topics on which its listing says it gives instant actions and answers.